Anthropic's guide "Scaling agentic coding across your organization" describes lines of code as "a notoriously spotty metric". In its chapter on measuring ROI (return on investment), the guide reports that teams are going beyond simply counting lines and are finding other ways to quantify the impact of agentic coding. Those ways are of two kinds, quantitative and qualitative.